After moving Claude Code work onto company servers, engineering manager Callum lists every way his people start tasks: the browser, phones, a nightly scheduled job, terminals, automated pull request reviews, and security scans. He wants to know which of them can land on his hosts.

Claude Code self-hosted environments, in public beta for Team and Enterprise organizations, run cloud sessions on infrastructure the organization operates. Sessions started from these surfaces can run in them:

- claude.ai/code
- the mobile and desktop apps
- cloud scheduled tasks
- the terminal, with `claude --cloud` or an `--environment` dispatch

Claude Tag sessions can run there as well. Claude Security and Code Review sessions don't route to self-hosted environments yet, and support for those two surfaces follows separately. Callum should leave both out of his capacity estimate for now.